**Sending queued messages immediately in Claude Code**

To push queued messages and the draft to Claude at once, press Ctrl+X Ctrl+S in Claude Code v2.1.275 or later. That shortcut functions in every terminal. Ctrl+Enter is bound to the same action, but it arrives as an ordinary Enter if the terminal does not report extended keys. With nothing running, the key simply submits the draft; in shell mode, the command is only queued. Both shortcuts trigger `chat:sendNow`, an action in the `Chat` keybinding context.